**`max_wait_seconds`, `maxRetries` and `status` in the Claude TypeScript SDK**

`max_wait_seconds` belongs to the wait tool entry that a TypeScript async tools loop places in an `Anthropic.ToolUnion[]`. It sets the longest single wait, a limit that the application's own code applies. `maxRetries: 10` goes to the `Anthropic` constructor and gives the client 10 retries. `status: "running"`, set on an `Anthropic.ToolResultBlockParam`, marks a tool call on the Messages API as unfinished, so its final result can follow later.

```typescript
const client = new Anthropic({ maxRetries: 10 });
const tools: Anthropic.ToolUnion[] = [
  { type: "wait_20261101", name: "wait", max_wait_seconds: 600 },
];
```